`deletion_protection` is a Boolean argument of the `anthropic_beta_workspace` resource in the Anthropic Terraform provider (public beta), and it defaults to `true`. While it is on, Terraform refuses to destroy or replace the workspace, since either action archives it. Destroying or replacing the workspace takes two steps. First set the argument to `false` and apply that change:

```terraform
deletion_protection = false
```

The destroy or replacement can be run after that apply.